**`--purpose`, `--protection-level` and `--labels` for a CMEK key**

`--purpose=encryption`, `--protection-level=hsm` and `--labels` are the flags that shape a Cloud KMS key for Claude's customer-managed encryption keys (CMEK) in `gcloud kms keys create`. The label carries the Anthropic organization ID in lowercase, without the `org_` prefix. Dropping `--protection-level=hsm` yields software protection, but HSM protection is what Anthropic strongly recommends.

```bash
gcloud kms keys create <your-key-name> \
  --project=<your-project-id> \
  --location=<region> \
  --keyring=<your-keyring-name> \
  --purpose=encryption \
  --protection-level=hsm \
  --labels=anthropic-org-<ORGANIZATION_UUID>=true
```